After the last question about an uploaded report has been answered, the file is still stored. The Claude Files API keeps a file until someone deletes it or its optional expiry arrives, and each organization has 1 TB of total storage. Cleanup in Python is one line that names the file by its ID: `client.files.delete(file_id)`. The call is free and needs SDK 0.124.0 or later.

```python
import anthropic

client = anthropic.Anthropic()

client.files.delete("file_011CNha8iCJcU1wXNR6q4V8w")
```